A meeting-notes agent shortens old messages before each request. The team dealt with the consequences on Claude Fable 5.1 and wonders whether Claude Opus 5.5 or Claude Sonnet 5.5 would let the habit slide.

Both run the same preserved-thinking prefix check as Claude Fable 5.1. The check asks whether the conversation ahead of a replayed `thinking` block is unchanged. For an edited history on the Claude API, the result depends on `prefix_mismatch_behavior`:

| Setting | Result |
|---|---|
| `"error"` | The request gets a 400. |
| `"drop_block"` | The block is dropped as `prefix_binding_mismatch`. |
| unset | A `thinking_mismatch_allowed` entry is reported. |

These results were observed on 2026-09-23 for Claude Opus 5.5 and on 2026-09-29 for Claude Sonnet 5.5. The team should expect its shortened messages to trip the check on all three models. One exception limits the table: Claude Sonnet 5.5's `"between_tools"` thinking type offers no `drop_block`.